**Same agent, same MCP server, two Claude models. Why would only one of them treat a refreshed tool list as an edit?**

The rule depends on the model. Under preserved thinking, the Claude API checks that the conversation before a replayed `thinking` block is unchanged, and anything that alters it is called an edit. With the MCP connector, a tool list that differs between one request and the next is an edit for Claude Fable 5.2 thinking blocks. For blocks from Claude Fable 5.1 or Claude Opus 5.5, the same change is not an edit. If your two models are Claude Fable 5.2 and one of those others, the asymmetry is expected. On any preserved-thinking model, test the integration, or pin the server's tool list where pinning is supported.